Getting a value back from JavaScript run inside a web page through Claude's beta Messages API depends on how the script ends: whatever the final expression evaluates to is returned. A `return` statement must not be used, so the code is written as `1 + 1` and not as `return 1 + 1`. This rule belongs to the browser toolset action `javascript_exec`, whose input is described by `BetaBrowserJavaScriptExecInput`.

```json
{
  "text": "1 + 1"
}
```